Parents can support a child's learning without doing the child's work when concepts are broken down for them, according to Tom Pryor, Head of Product at the education company ClassDojo. Speaking in Anthropic's case study of how ClassDojo uses Claude, he attributed this function to the ClassDojo tool named Homework Helper.